**Can a progress update ever be the final block, with no tool call after it?**

*My parser assumes a `tool_use` always follows one.*

It can, so the parser needs to allow for it. On models that write progress updates as `thinking` blocks (beta), such as Claude Sonnet 5.5, an update normally introduces a tool call. The exception is a response that stops early, shortly after a tool call or result, on one of these:

- `max_tokens`
- `model_context_window_exceeded`
- `stop_sequence`

In that case the last block can be an update that stands in for the work left unfinished. If Resumable Messages is turned on, the response doesn't include such a block.